With `count_tokens`, the Claude API reports how many tokens a prompt or file contains without running inference. In a cost audit it feeds the estimated baseline, the starting cost per task worked out from a project's code when that figure isn't taken from usage history or a paid baseline run. The counts it returns are paired with current rates from Anthropic's Pricing page. A baseline built this way is labeled an estimate and sanity-checked against any known monthly bill.